A 413 `request_too_large` response means that a request held more bytes than its endpoint accepts. The first-party Claude API sets a separate maximum for each endpoint type:

| Endpoint type | Maximum request size |
| --- | --- |
| Messages API | 128 MB |
| Token Counting API | 128 MB |
| Batch API | 256 MB |
| Files API | 500 MB |

On the first-party Claude API, this error is produced by Cloudflare, so the oversized request never arrives at the API servers. The figures are stated for the first-party API, not for other platforms.